Mariana runs the technical side of an online yoga studio, and her browser-based class room has a frustrating bug: students join a session, but nobody's camera picture appears on the page. Her app is built on the Zoom Video SDK for Web, a JavaScript library for custom video sessions.

The video-sdk/web skill, part of the partner-built Zoom plugin for Claude in the anthropics/knowledge-work-plugins repository, has a quick-reference entry for "Video not showing". Its advice is to use `attachVideo()` and check events. `attachVideo()` returns a VideoPlayer element that the app must append to the DOM. The SDK is also event-driven, so the app has to listen for events such as `peer-video-state-change`, `user-added` and `user-removed` to render participant videos. Students who arrive mid-class won't see existing videos automatically; the app must iterate `getAllUser()` and call `attachVideo()`. The skill's Video Rendering example (examples/video-rendering.md) covers the details.